Priya maintains a Model Context Protocol (MCP) client library and is reviewing a pull request that adds icon support. The contributor cites SEP-973, "Expose additional metadata for Implementations, Resources, Tools and Prompts," as proof that the field types are right, and she wonders whether that settles the question.

It does not settle it alone. SEP-973 is a Standards Track proposal for MCP, created on 2025-07-15 by @jesselumarie, and its status is Final. A Final SEP is kept as a historical record of the design as it was accepted, and protocol changes made after finalization are not reflected in it. Priya can read SEP-973 to learn why `icons` and `websiteUrl` were introduced, but she should check the pull request against the current MCP specification and its changelog, which hold the authoritative requirements.